**How to turn a tool evaluation report into a list of tool fixes**

The Claude Cookbook "Tool evaluation" notebook (September 10, 2025) evaluates tools with an agent written in Python. Its system prompt, `EVALUATION_PROMPT`, asks for a summary in `<summary>` tags, tool feedback in `<feedback>` tags and a final answer in `<response>` tags. The agent loop sends it like this:

```python
client = Anthropic()
model = "claude-sonnet-4-6"

response = client.messages.create(
    model=model,
    max_tokens=4096,
    system=EVALUATION_PROMPT,
    messages=messages,
    tools=tools,
)
```

1. **Scan each task entry.** An entry lists the Prompt, Ground Truth Response, Actual Response, a Correct mark (✅ or ❌), Duration in seconds, Tool Calls, Summary and Feedback.
2. **Read Feedback even when Summary is empty.** The sample report's sphere task showed "N/A" as its Summary, but its answer of 304.65 was marked correct and its Feedback still listed problems and suggestions.
3. **Note what the agent approves of.** For the sample calculator tool, the agent consistently found the name "calculator" clear and descriptive, so the name needed no fix.
4. **Collect complaints that repeat across tasks.** The `expression` parameter came up in the sphere, standard deviation and pH entries for the same reason: it had no documentation of supported syntax, operations or functions.
5. **Review the error text.** According to the agent, the calculator's error messages indicated that a function was missing but gave no alternative or guidance. The recommended fix was an error message that suggests the correct syntax.
6. **Write one fix per recurring complaint.** For this calculator, that list would include documenting `expression` and rewriting the error messages.